**Q: Our SOC 2 audit is coming up and our documentation is a pile of files with no order to it. Is there an Anthropic product that can get it into shape?**

Yes, Claude Cowork in the Claude desktop app fits this job. Give it a folder of scattered policy documents, contracts, and records, and it turns them into an organized, clearly named collection that is ready for regulatory review. Files called things like "policy_v2_final.docx" or "scan0042.pdf" can be renamed with clear titles and grouped by the control area they cover, such as Access Control or Change Management. Tell Claude in your prompt which framework and scope apply, for example SOC 2 covering security, availability, and confidentiality, so it has something to sort the documents against.